**Q: A conversation from about two and a half weeks ago vanished from my Claude session list in VS Code. Was it deleted?**

It was probably archived. By default, the Claude Code VS Code extension moves sessions to **Archived sessions** after 14 days without activity.

To find it, open either Session history (the button at the top of the chat panel) or the sessions list (the Claude icon in the Activity Bar). Turn off any filters, then expand **Archived sessions** at the bottom of the list.

Archiving doesn't keep a session forever. Claude Code deletes sessions after 30 days by default, and that includes archived ones.